**Is `page` a page number when listing vaults?**

*I was planning to loop `page=1`, `page=2` and so on against `GET /v1/vaults` in the Claude API. Is that how it works?*

No, `page` on the beta List Vaults endpoint is a string token, not a counter. For the first page, leave `page` out altogether. That response includes a `next_page` value, and you send that value as `page` to fetch the next batch:

```bash
curl "https://api.anthropic.com/v1/vaults" -G \
    --data-urlencode "page=page_MjAyNS0wNS0xNFQwMDowMDowMFo=" \
    -H 'anthropic-version: 2026-10-21' \
    -H 'anthropic-beta: managed-agents-2026-04-01' \
    -H "Authorization: Bearer $ANTHROPIC_API_KEY"
```

The token shown is a sample, so substitute the one from your own previous response. Repeat until `next_page` comes back null, which means no results remain.